Validating changed plugins, refreshing stale external SHAs and reviewing external plugins for safety are three separate CI jobs for a Claude plugin marketplace. In anthropics/claude-plugins-community on GitHub, three composite actions cover them as one system: `validate-plugins` does the first, `bump-plugin-shas` the second and `scan-plugins` the third. All of them live under `.github/actions`. Anyone looking for them should know that the repository is deprecated according to its README, with archiving and then deletion announced.